**Reference card: Datadog query languages and fixed vocabularies**

The datadog-api skill in Anthropic's claude-tag-plugins repository records two query syntaxes and several closed lists of values for the Datadog REST API.

**Metric queries** follow this template:

```
space_agg:metric.name{tag:val, tag2:val2} by {group}.rollup(method, interval)
```

The leading space aggregator has five options: `avg`, `sum`, `min`, `max` and `count`. As in the Datadog UI, a query can use arithmetic (`a / b * 100`) and functions (`rate()`, `diff()`, `ewma_10()`).

**Log queries** look like this:

```
service:web status:error @http.status_code:>=500 "exact phrase" -excluded
```

An unprefixed field is reserved: service, status, host or source. A field starting with `@` is a log attribute.

**Log aggregations** form a longer list than metric space aggregators. `POST /api/v2/logs/analytics/aggregate` groups logs into buckets by facet, using `filter`, `compute` and `group_by` in its body. Besides `count`, `avg`, `sum`, `min` and `max`, it offers `cardinality`, `median` and five percentiles: `pc75`, `pc90`, `pc95`, `pc98` and `pc99`.

**Monitor types** number thirteen. Eleven end in "alert": `metric alert`, `query alert`, `log alert`, `trace-analytics alert`, `slo alert`, `event-v2 alert`, `process alert`, `rum alert`, `ci-pipelines alert`, `audit alert` and `database-monitoring alert`. The remaining two are `service check` and `composite`.

**Monitor states** appear in `overall_state`, whose values are capitalized: `OK`, `Alert`, `Warn`, `No Data`, `Skipped`, `Unknown` and `Ignored`.